A bakery's ordering bot has a system prompt that mentions a tool called `place_order`, yet the Java class behind it is `CakeOrderRequest`. The developer doesn't want to rename a class that the rest of the codebase depends on.

By default, the Anthropic Java SDK takes the simple name of a tool class and converts it to snake case, so this tool would be called `cake_order_request`. Annotating the class with `@JsonTypeName` sets another name, and the SDK uses that value as written:

```java
@JsonTypeName("place_order")
static class CakeOrderRequest {

    public String flavour;
}
```

The class is then added with `.addTool(CakeOrderRequest.class)` on the beta `MessageCreateParams` builder. Claude's tool calls carry the tool's name, and `toolUseBlock.name()` on a `BetaToolUseBlock` returns it. Any code in the bot that compares that name should now check for `place_order`.